A teacher building a grading helper wants Claude Sonnet 5.5 to explain in ordinary sentences why an essay earns its score, then give the scores as data his spreadsheet script can read. He has heard that current Claude models can lock output to a schema and wonders if prompt wording still matters.

It does in his case. Structured outputs, set through `output_config.format` with a JSON schema, are the choice when output must be guaranteed to match that schema. Prompt-based JSON techniques remain useful in two situations: when you want free-form reasoning around the JSON, and when you are working with prompts alone.

He can ask Claude to reason first and then put the JSON inside named tags, which his code extracts afterward. Tags and stop sequences work on every Claude model. Prefilling the reply is different: only Claude Haiku 4.5 accepts it.